**Q: I assumed `version` in a Claude Code `plugin.json` is just an informational semver label. Does it actually do anything?**

It does something, and it isn't held to semver. The `version` field in a plugin manifest is a plain version string that isn't checked against semver. Once you set it, the plugin is pinned: users stay on that version until you, the author, change the string.

```json
{
  "name": "deploy-tools",
  "version": "1.2.0"
}
```

Three kinds of plugin aren't pinned by this field:

- a plugin with a `command` source
- a plugin from a marketplace hosted on claude.ai
- a plugin loaded in place from a marketplace that was added from a local path

For any other plugin, change `version` when you want users to move on from the current one.